Gareth, a procurement specialist, typed "write a note saying I used AI on my supplier report" and gave no other information. The text he got back could have been attached to any document.

When drafting an AI diligence statement (a disclosure of AI's role plus the author's responsibility for the output) with an AI tool, the first step is to describe the project and the specific tasks AI performed. More detail produces a more precise and useful statement. A fuller prompt names the tasks, the material supplied, the review, and the changes:

```
I need an AI diligence statement for a supplier comparison. I used Claude
to summarize four suppliers' pricing and delivery terms from quotes I
provided. I reviewed each summary against the original quotes, corrected
one delivery window, and added our warehouse team's feedback. Please
draft a statement for the end of the report. Keep it concise but specific.
```